**Q: Our process has a normal path and then a bunch of "well, except when..." cases. It seems like I ought to tell `/process-doc` about those too. Is that what it wants?**

Yes. The `/process-doc` skill in Anthropic's Operations plugin lists "Include the exceptions" among its tips, and says that "Usually we do X, but sometimes Y" is the most valuable part to document. The skill's description also names capturing the exceptions and edge cases of how work actually gets done as one of its intended uses. Those cases have a place in the resulting standard operating procedure (SOP): a section called Exceptions and Edge Cases, where a table pairs each scenario with what to do.